A company running Claude on Amazon Bedrock turns to AWS for access, while one using Claude Models on Google Cloud (Google managed) turns to Anthropic's people: its account team if it has one, and the Anthropic sales team otherwise. These are the two platform-specific ways to obtain Enterprise Frontier Safeguards (EFS), which is in beta.